**Runbook for the primary owner: switching on the Claude Enterprise Analytics API**

This procedure can be carried out by one person only. In a Claude Enterprise organization, the primary owner alone can turn on the Analytics API and create Analytics API keys.

1. Open the API settings page in claude.ai at https://claude.ai/admin-settings/api-access. In the menus, it is **API** under **Organization settings**.
2. Turn on the **Analytics API** toggle.
3. In the **Keys** section, click **Create key**.
4. Give the key a name and select the `read:analytics` scope.
5. Click **Create**, then copy the displayed secret into your secrets manager.

**What you created.** An Analytics API key is an Enterprise Admin API key that carries the `read:analytics` scope. Two APIs accept it: the Claude Enterprise Analytics API and the Usage and Cost Analytics API. The scope does not cover Admin API endpoints such as those for members and invites; an Enterprise Admin API key needs other scopes for those.

**What to tell the developer.** Endpoints of the Claude Enterprise Analytics API live under this base path:

```
https://api.anthropic.com/v1/organizations/analytics/
```

A cURL request sends the Analytics API key in the `x-api-key` header and also includes the `anthropic-version` header.

**What your plan changes.** Engagement and adoption data is available on every Enterprise plan. The cost and usage endpoints, which give token usage and cost over time per user and for the organization, apply to usage-based Enterprise plans. On a seat-based Enterprise plan, those endpoints reflect usage credits only, so tell the developer which plan type the organization has.